**The `tunnel_id` path parameter**

`tunnel_id` is the single path parameter of Reveal Tunnel Token, an endpoint in the Claude API's Tunnels API. It is a string holding the ID of the tunnel, which has the form `tnl_...`. The value fills the placeholder in `POST /v1/tunnels/{tunnel_id}/reveal_token` and selects the tunnel whose connector token, a credential, is revealed. The Tunnels API is in research preview, requires `anthropic-beta: mcp-tunnels-2026-06-22`, and may change without a deprecation period.